`$ANTHROPIC_BASE_URL` is what belongs in a cURL sample's address when you run it against a self-hosted Claude Managed Agents server. Wherever a sample contains `https://api.anthropic.com`, substitute the variable so that the request goes to your server. If you leave the original address in place, the request and the credential attached to it are sent to Anthropic. This applies, for example, to the calls that archive and delete a session.